Keiko's company wants all outgoing Claude traffic from its TypeScript apps sent to an internal address. She had started patching request URLs by hand after the client built them, which broke with every refactor.

The `AnthropicGoogleCloud` client in `@anthropic-ai/google-cloud-sdk`, the SDK for Claude Models on Google Cloud (Anthropic managed), normally derives its base URL from three settings: `project`, `location` and `workspaceId`. The `baseURL` option replaces that derived address outright, so no patching is needed:

```ts
const client = new AnthropicGoogleCloud({
  baseURL: 'https://my-proxy.example.com',
});
```

To change the address per environment without touching code, Keiko can set `ANTHROPIC_GOOGLE_CLOUD_BASE_URL` instead. When neither is set, the client goes back to building the URL from the project, location and workspace id.